**`addPlugins` on Claude Code older than v2.1.301**

`addPlugins`, the option of the TypeScript Agent SDK's `reloadPlugins()` that loads new plugin folders mid-session, is ignored by any Claude Code executable older than v2.1.301. Such an executable reloads just the plugins the session already had, so the requested folder never appears in `result.plugins`. Read `claude_code_version` on the init message to see which version is running, and switch to an executable at v2.1.301 or later. The SDK side must be v0.3.301 or later.